The `statusLine` field configures the Claude Code status line, the custom bar at the bottom of the interface, by hand. Add it to your user settings at `~/.claude/settings.json` (where `~` is your home directory) or to project settings. Set `type` to `"command"`, and point `command` to either a script path or an inline shell command.

```json
{
  "statusLine": {
    "type": "command",
    "command": "~/.claude/statusline.sh"
  }
}
```